# Launch checklist: exporting anthropic Python SDK spans to an OTLP backend

Work through these checks before relying on OpenTelemetry traces of Claude requests in a deployed Python service. OTLP is the OpenTelemetry Protocol that your backend accepts. The SDK's tracing is in beta, so span names and attributes can change between versions.

**1. The exporter is attached.** Your tracer provider, the globally registered object that creates spans, needs a batch processor wrapping the OTLP exporter:

```python
from opentelemetry.exporter.otlp.proto.http.trace_exporter import OTLPSpanExporter
from opentelemetry.sdk.trace.export import BatchSpanProcessor

provider.add_span_processor(BatchSpanProcessor(OTLPSpanExporter()))
```

**2. The environment names the backend.** With no arguments passed, the exporter picks up `OTEL_EXPORTER_OTLP_ENDPOINT` and `OTEL_EXPORTER_OTLP_HEADERS` from the environment. Set them where the service runs.

**3. The client's effective settings are the ones you intend.** Print `client.open_telemetry` in the deployed environment. It reflects constructor arguments combined with any `ANTHROPIC_OPEN_TELEMETRY*` environment variables. Compare the output with what `anthropic.Anthropic()` reports when given no tracing arguments:

```python
{'propagation': True, 'traces': {'enabled': True, 'content_mode': 'metadata_only', 'max_content_bytes': 750000}}
```

`'enabled': True` means tracing is on. `'propagation': True` means `traceparent` propagation is on, and that header is what links the Claude API's server-side spans to the SDK's.

**4. The header format is readable by the Claude API.** The SDK relies on your application's global propagator, which turns trace context into request headers. A system set up for another format, B3 for example, must also have the W3C trace-context propagator. Without it the API can't read the header.

**5. A destination exists, if you want server-side spans.** These are available on the Claude API only, and an organization admin registers the destination in the Console.